**Briefing: Cognito Forms Plugin for Claude, Access and Tools**

*What it is.* The Claude marketplace carries a Cognito Forms plugin under the tagline "Create forms, analyze submissions, and download files". It is meant for making forms and managing form data from inside Claude. The listing is found at claude.com/marketplace/plugins/cognito-forms and includes an "Add to Claude" link.

*Who can use it.* The listing states that it is available on Pro, Team, and Enterprise plans.

*Who can set it up.* Setting up the connector takes Administrator access in the user's Cognito Forms organization. This condition applies in addition to the plan requirement, so someone on an eligible plan still needs that access to perform the setup.

*Which tools it lists.* A tool, in this context, is a named operation that the plugin provides. Cognito Forms lists ten of them. Seven have names that begin with `get_`:

- `get_document`
- `get_entry`
- `get_entry_views`
- `get_file`
- `get_form_schema`
- `get_forms`
- `get_entries_in_view`

The remaining three are named with other verbs:

- `manage_entry`
- `provide_mcp_server_feedback`
- `set_form_availability`

Some of the names are close enough to confuse. `get_entry`, `get_entry_views` and `get_entries_in_view` are three separate tools, as are `get_forms` and `get_form_schema`, and the plugin lists `get_document` and `get_file` individually as well.